**MCP is an open community, so why can't anyone just spin up a group whenever they like?**

SEP-1302, created on 2025-08-05, weighed exactly that option for Model Context Protocol (MCP) Working Groups and Interest Groups and rejected it. The proposal acknowledged that a free-for-all creation process would be very community-driven. Its objection was overlap: groups covering similar ground would quickly fragment conversations and collaboration to an untenable level. It concluded that a centralized point of discernment was needed. For Working Groups, the SEP had creation start with a template that a community moderator reviews before calling a moderator vote, with core and lead maintainers able to veto. As a Final SEP it is a historical record and omits later changes.